**The Claude Fable 5.2 counterpart for verified organizations**

Organizations that have passed one of Anthropic's verification programs, the Cyber Verification Program being one example, have a model that parallels Claude Fable 5.2 and is restricted to them. That model is Claude Mythos 5.2. When upgrading from `claude-mythos-5`, check access first: make sure your organization can use the new model, and only then change the ID to `claude-mythos-5-2`.